A technical writer wants a screenshot of one agent checking another's travel plan. The plan comes back fine, but there is no sign that a second agent ever looked at it.

In the road trip planner quickstart in anthropics/claude-quickstarts, the planner agent hands itineraries to a reviewer agent, and the handoff appears as thread events in the rail. If none appear, there are two possible causes. The question may have been small enough for the planner prompt's "skip the review" branch to apply, or the planner's roster, its list of agents to coordinate, may be empty.

He asks for a full multi-day itinerary, and he checks that the roster shows the reviewer's ID and version:

```bash
ant beta:agents retrieve --agent-id "$(jq -r '.resources["./agents/roadtrip-planner.md"].id' claude-lock.json)" --transform multiagent
```